**Troubleshooting: behavior changes after upgrading the Anthropic C# SDK to 13.18.0 or 13.19.0**

*`trust_grants`, `external_id` or `external_user_onboarded_at` is missing from beta user profiles.* Version 13.18.0 (2026-12-07) removed all three, plus the `trust_grants` type. Switch to `programs`, `external_user_details.reference_id` and `external_user_details.onboarded_at` respectively.

*Beta user profile responses do not match the SDK types.* Check for `user-profiles-2026-08-18` or `user-profiles-2026-09-04` among the beta values you pass. As of 13.18.0, either one returned its older format, which the types do not describe. To read or write `policy_attestations`, pass `platform-efs-attestation-2026-11-05`; the eligibility list methods sent it on their own. Each attestation value was an object, or null to withdraw it.

*Repeated property names are accepted, or a converter is skipped.* In 13.18.0, unions (types holding one of several variants) started reading JSON like models, for speed. When you deserialize one with your own `JsonSerializerOptions`, `AllowDuplicateProperties = false` no longer rejects duplicates inside it, and a custom `JsonConverter<JsonElement>` is bypassed for its value. Client reads did not change.

*`JsonException` appears while parsing structured output.* Version 13.19.0 (2026-12-09) made `StructuredOutput.Parse<T>(JsonElement)` and `StructuredOutputModel.FromJsonElement<T>` skip the copy to a string and throw it for invalid UTF-8, replacing `InvalidOperationException`.

*`InvalidOperationException` appears after a successful parse.* Those two methods stay silent when `T` lacks a property for the invalid value or stores it as raw JSON (`JsonElement`, `object` or extension data). The exception comes later, on reading the value as a string.

*Fallback request bodies look different.* Since 13.19.0, bodies rewritten by `BetaRefusalFallbackHandler` leave `+`, `<`, `>`, `&`, `'`, backticks and most non-ASCII text unescaped instead of writing `\uXXXX`. The JSON has the same meaning.